**Which failed Claude API calls get resent without extra code**

A dropped connection, a 408, a 409, a 429, or any status of 500 or higher from the Claude API does not have to be caught and resent by hand in Python. Those cases are retried with exponential backoff, and on rate-limit responses the `Retry-After` header sent by the API is respected. This behavior is the Anthropic Python SDK's built-in automatic retry, and the number of attempts is set with `max_retries` on the `anthropic.Anthropic` client.